An API key's `scope` is the field that Anthropic's Admin API returns on version `2026-10-21` where `workspace_id` used to be, in responses that list, retrieve or update keys. Its values differ as well as its name. Version `2023-06-01` reported `workspace_id` as `null` in two cases: a key in the Default Workspace and an all-workspaces key. Under `2026-10-21`, `scope.workspace_id` is the real ID of the workspace the key belongs to, and that includes the Default Workspace. A plain find-and-replace of the field name therefore doesn't preserve the old logic.